By mistake, a developer at a furniture maker ran the certificate renewal for the delivery-scheduling assistant's tunnel twice within a minute. The second run produced yet another certificate, although the first still had about 90 days to live. He suspects a bug.

It is the default behavior. In MCP tunnels on Claude Platform (research preview), `setup renew-cert` issues a new server certificate from the stored CA, and its `--renew-before` flag defaults to `0`, which means always renew. Without the flag, every run reissues.

Passing a duration turns the flag into a threshold: the command skips renewal if the existing certificate has more than that much time remaining.

```bash
docker compose run --rm setup renew-cert --output dir:/path --renew-before=720h
```

With this value, an accidental second run does nothing, because the fresh certificate has more than 720 hours (30 days) left.